**How does auth work with curl when creating an external key on Claude Platform on AWS? I've only ever passed my Anthropic API key as a Bearer token.**

On Claude Platform on AWS you sign the Create External Key request with AWS credentials using SigV4, AWS's request-signing scheme, in place of the Bearer key. Three pieces do it: `--aws-sigv4` with the region and the service name `aws-external-anthropic`, `--user` with the access key ID and secret, and the `x-amz-security-token` header with the session token.

```bash
curl https://aws-external-anthropic.$AWS_REGION.api.aws/v1/organizations/external_keys \
    -H 'Content-Type: application/json' \
    -H 'anthropic-version: 2026-10-21' \
    --aws-sigv4 "aws:amz:$AWS_REGION:aws-external-anthropic" \
    --user "$AWS_ACCESS_KEY_ID:$AWS_SECRET_ACCESS_KEY" \
    -H "x-amz-security-token: $AWS_SESSION_TOKEN" \
    -H "anthropic-workspace-id: $ANTHROPIC_AWS_WORKSPACE_ID" \
    -d '{
          "provider_config": {
            "kms_arn": "arn:aws:kms:us-east-1:111122223333:key/abcd1234-5678-90ab-cdef-000011112222",
            "type": "aws"
          },
          "user_profile_id": "uprof_01SDCCSbTxrXDpWc1phhtcfK"
        }'
```

The call creates a KMS key config owned by your organization.